A backend developer at a publishing firm is writing code that reads the results of a membership lookup in the Claude API's Compliance API. He wants to name his data model after whatever the API reference calls the returned user data, so that teammates can match his code to the documentation later.

In the Compliance API's organization Users reference, the name he is looking for is `UserListResponse`. It is an object, and the reference describes it as "User member information for compliance responses."

That object is documented on the same Users page as the endpoint that lists an organization's current user members:

```
GET /v1/compliance/organizations/{org_uuid}/users
```

He labels his model `UserListResponse` and notes in a comment that it holds user member information for compliance responses.